**Q: Three web search types. Differences?**

Claude's web search server tool has these versions, oldest first:

1. `web_search_20250305` is the earliest of the three.
2. `web_search_20260209` adds dynamic content filtering.
3. `web_search_20260318` adds response-inclusion control.

These versions are capability-keyed, which means the new and old ones are both current and the choice depends on whether you need what a later version adds. An integration that needs neither dynamic content filtering nor response-inclusion control can stay on `web_search_20250305`. All three run on Anthropic's infrastructure without a beta header. Check model compatibility for the version you pick, because supported models vary by tool version.